**Q: Expected `1500`, got "The total is 1,500." Marked wrong. How do I stop my Claude eval from failing right answers?**

Your grader is too rigid, a known weakness of exact-match and substring scoring. That example trips on two things: a thousands separator and a sentence wrapped around the answer. Other usual culprits are whitespace, casing, `4` vs `4.0`, markdown fences and units. There are two fixes. Normalise both sides, the expected value and the model's output, before comparing them, or accept a small set of equivalent forms for each case. After changing the grader, rerun your variants, since scores from before and after a grader change are not comparable.